**My understanding is that the funnel diagnosis in Adspirer Marketing Analytics & Attribution looks at tracking before anything else. Is that correct?**

Yes, tracking comes first. According to the plugin's Claude marketplace listing, Adspirer Marketing Analytics & Attribution diagnoses a conversion funnel in a set order: tracking → traffic → conversion → spend. The listing adds that the diagnosis "stops at the first broken step instead of guessing." If tracking is broken, for example, the diagnosis ends there and does not move on to traffic, conversion or spend. If tracking checks out but traffic is the broken step, it halts at traffic. The plugin's tool list includes one named `diagnose_funnel`.